Imagine asking Claude, through the Claude API's code execution tool, to fix a typo in a script. Three questions follow, and each has a block type that answers it. How did the file operation turn out? Read `text_editor_code_execution_tool_result`. Which action did Claude take? Read `server_tool_use`. How does Claude explain its work? That is found in the `text` blocks.